A university's lab-supplies agent orders reagents by calling a purchasing function, and the developer wants the quantity and catalog number always to arrive in the right shape. A colleague elsewhere suggests having the API enforce the schema. The university's organization on Claude Platform uses customer-managed encryption keys, and the agent runs on Claude Fable 5.2.

The colleague's advice doesn't apply here. Structured outputs aren't available for Claude Fable 5.2 or Claude Mythos 5.2 in an organization with customer-managed encryption keys. The restriction covers both forms: strict tool use, which is set with `strict: true`, and JSON outputs.

The developer should leave out `strict` and validate each tool input in application code before placing an order. Forcing the call is no substitute, since on Claude Fable 5.2 `tool_choice` values of `{"type": "any"}` and `{"type": "tool", "name": "..."}` return a 400 `invalid_request_error`.